November 30, 2026, is the date to compare against when tags are missing from a claude.ai project that moved from classic to the new projects experience. If the upgrade happened on that day or earlier, adding the tags a second time might be necessary. The normal behavior of an upgrade is that tags carry over, with the upgraded project receiving the project tags (beta) of the classic one.